**Partial 404s on message reads: temporary or lasting**

A 404 on some, but not all, Safety Cases API message reads (requests to read a flagged message) may clear on its own. Check the request against the limits on message reads first, then retry later. Possible causes of a lasting error on Claude Platform, Claude Platform on AWS, and Claude Models on Google Cloud (Anthropic managed) include these: the message has expired, it is no longer flagged, or none of your Safety Cases lists it.